To make Claude Desktop use Claude.ai sign-in every time, whether or not a third-party connection is named in the configuration, an administrator sets `deploymentMode` to `1p`. Users then cannot sign in with a Claude API account or create a setup of their own. Leaving the choice to each person needs no setting at all, and writing `any` gives the same result as omitting the key. Versions before 4.16336.0 do not read `deploymentMode`.